**`AnthropicClient`: one per application**

`AnthropicClient` is the Anthropic Java SDK's synchronous client for the Claude API, and an application should create no more than one SDK client. Every client has a connection pool and thread pools, and these are more efficient when requests share them. Build the client once and route all requests through that instance:

```java
import com.anthropic.client.AnthropicClient;
import com.anthropic.client.okhttp.AnthropicOkHttpClient;

AnthropicClient client = AnthropicOkHttpClient.fromEnv();
```